# True or false: five beliefs about programmatic tool calling

These statements concern programmatic tool calling on Claude Platform, where code running in the code execution container calls your tools. The feature needs tool version `code_execution_20260120` or later. Claude Haiku 4.5 accepts those tool versions but does not support the feature.

**"Any tool in my request can be called from code."** False. MCP connector tools are not callable programmatically. The same holds for the computer use and browser use toolsets, `computer_toolset_20260801` and `browser_toolset_20260801`, which accept no `allowed_callers` value other than `"direct"`.

**"A script that makes many tool calls counts once against rate limits."** False. Calls from code execution fall under the same rate limits as regular tool calls, and every call is counted individually. A loop over 50 endpoints adds 50 calls.

**"The data my tool returns to the script is not counted as tokens."** True. Results of programmatic calls are excluded from input and output token usage. What counts is the final code execution result plus Claude's response. Pricing for the feature is the same as pricing for code execution.

**"I can add a short note for Claude as long as it comes after the tool results."** False while programmatic calls are pending. The responding `user` message must consist solely of `tool_result` blocks, and a text block is invalid in any position. The belief is correct for regular client-side tool calls, where text after the results is allowed.

**"A `text` block is still allowed inside a tool result."** True, and it is a separate rule from the previous one. Within each `tool_result` that answers a programmatic call, `content` may be a string or `text` blocks. An image block, a document block or any other type is rejected, so a chart-producing tool cannot hand its picture to the script this way.